**Republishing MCP server metadata while the package stays unchanged**

Updating only the metadata of a Model Context Protocol (MCP) server means publishing again with a unique version, even though the package or remote URL is the same. Authors who anticipate this in the MCP Registry (currently in preview) should give the server a top-level value like the following while the package's own `version` remains `1.2.3`:

```json
"version": "1.2.3-1"
```

Order matters: if `1.2.3` is already published, a later `1.2.3-1` will not become "latest", since it sorts earlier. This type of string is a semantic prerelease version.